**What `updated_at` measures on the remote session list**

`updated_at`, as returned by `GET /v1/compliance/apps/sessions/remote` in the Claude Compliance API for Claude Enterprise, is the time of a session's latest transcript activity. Passing `order_by=updated_at` with `updated_at.gte` or `updated_at.gt` puts the least recently active sessions first. Entries carry the same fields as in the default `created_at` order. The lower bound is not exact: sessions last active shortly before the time you pass can also be in the results.